**Q: Checklist for a SEP that takes an MCP extension from Beta to Stable?**

SEP-3392, the Model Context Protocol's Extension Lifecycle process (created 2026-09-25), says this Extensions Track SEP MUST:

1. Link the Beta SEP and the extension's location.
2. Show real use through the known-implementations list, the public list of implementations and feedback that Extension Maintainers SHOULD keep during Beta.
3. Show two independent implementations that interoperate, at least one client-side and one server-side. Two servers with no client do not qualify.
4. Carry a conformance scenario that meets the requirements SEP-2484 sets for a Standards Track SEP.

The fourth item has one exception: it is not required when the extension has no observable protocol behavior. SEP-3392 extends SEP-2484 to cover Extensions Track SEPs that move an extension to Stable.